A green check mark appears beside every finished Anthropic case on a translation agency's status page, and the team lead has noticed that one of them was never answered.

Closed doesn't mean answered. In the Safety Cases API (in beta, part of the Compliance API), a Safety Case with `status.type` set to `closed` explains why in `status.reason.type`:

| Value | Meaning |
| --- | --- |
| `responded` | Anthropic has the team's response. |
| `window_ended` | No valid response arrived within 7 calendar days of `created_at`. |
| `ended_by_anthropic` | Anthropic ended the Safety Case before that. |

The check mark belongs on `responded` only. The page also needs a neutral label for reasons it doesn't know, because Anthropic can add close reasons. The API always supplies `status.reason` for a closed Safety Case, but in a Safety Case file, the copy that Anthropic can write to the agency's cloud bucket, it can be `null`.